A platform engineer wants the shell commands Claude Code runs to stay away from his Git logins, his Kubernetes folder, and the GitHub token in his environment. His workaround has been unsetting the token by hand before each session.

Claude Code's Bash sandboxing has a setting for this, `sandbox.credentials`, placed in `~/.claude/settings.json`. Its `files` list takes entries with `path` and `mode`, and its `envVars` list takes entries with `name` and `mode`:

```json
{
  "sandbox": {
    "credentials": {
      "files": [
        {"path": "~/.git-credentials", "mode": "deny"},
        {"path": "~/.kube", "mode": "deny"}
      ],
      "envVars": [{"name": "GITHUB_TOKEN", "mode": "deny"}]
    }
  }
}
```

This denies sandboxed commands two credential locations and one variable. To block Claude's Read tool from those files too, he adds a `Read` deny rule.